# Worked Example: A Mid-Incident Status Update

The incident-response skill in Anthropic's Engineering plugin posts a status update through its update mode, `/incident-response update [status]`. Its other two modes are `/incident-response new [description]`, which starts a new incident, and `/incident-response postmortem`, which generates a postmortem from incident data. With no mode given, the skill has Claude ask which phase the incident is in.

Suppose a team's search feature is degraded for many users, the cause is unknown, and the incident is rated SEV2. The skill's template, filled in with these hypothetical details, reads:

```markdown
## Incident Update: Search degraded
**Severity:** SEV2 | **Status:** Investigating
**Impact:** Many users see slow or failed searches
**Last Updated:** 14:20

### Current Status
Search is degraded. The cause is not yet known.

### Actions Taken
- Assigned roles
- Set up war room

### Next Steps
- Review search metrics, ETA 14:35
- Next update at 14:40

### Timeline
| Time | Event |
|---|---|
| 14:05 | Alert received |
```

The status field takes one of four values: Investigating, Identified, Monitoring or Resolved.

This update follows the skill's communication guidance, which calls for clear, factual updates at a regular cadence that say what is happening, who is affected, what is being done and when the next update is. It goes out before the cause is known, because the skill's first tip is to start writing immediately and update as more is learned. It offers no guess about the cause, because the second tip limits updates to what is known, what has been done and what is next, with no speculation. The third tip applies later: postmortems are blameless and focus on systems and processes, not individuals.